An Excel audit workbook is the deliverable Claude in Claude.ai can build to document a statistical verification of a paper. It gives each analysis a separate sheet showing the calculations step by step, and it adds a summary sheet highlighting the issues found. To make it easy to navigate, the user can ask for professional formatting, frozen headers, filtered columns and clear notes explaining the findings.